Binder-gauntlet's honest-limits language, part of the skill in Anthropic's life-sciences repository for designing and checking de novo miniprotein binders, sets a rule about binding pose. It states: "A design that is confidently predicted in a pose other than the designed one has failed this check even if its confidence is high." The predicted pose has to be the designed pose, and a high confidence value does not rescue a design whose prediction lands in a different one.